**Finishing a possibly half-saved request in the Claude API**

A request to the Claude API's Organization endpoints can fail in a way that may leave part of its changes saved and part unsaved. The remedy is to resend that identical request, which completes it without redoing whatever was already saved. The API reports this uncertain state with HTTP status 503 and the error code `change_outcome_unknown`, whose details object is `ChangeOutcomeUnknownErrorDetails`.